**Which beta header goes with programmatic Claude Tag changes**

A developer who wants to set up Slack channels or attach Bundles in Claude Tag through API requests has two conditions to check first. The organization must be on Claude Enterprise, because no other kind of organization has access. The feature is also a beta rather than a general release, identified by the beta header value `experimental-claude-tag-2026-10-21`. The interface under those two conditions is the Claude Tag API.